A sales engineer has built a slide deck in pale blues and white and now wonders which color should draw the eye and which should add a metal-like touch. If the deck follows Arctic Frost, a winter-inspired theme in the theme-factory skill of Anthropic's anthropics/skills repository, the roles are already assigned. Steel Blue, hex code `#4a6fa5`, is the primary accent color. Silver, hex code `#c0c0c0`, is for metallic accent elements. Both are accents, meaning colors that stand out against the background, but their jobs differ. The engineer therefore uses `#4a6fa5` as the main accent across the deck and reserves `#c0c0c0` for elements meant to look metallic. The theme's other two colors, Ice Blue and Crisp White, cover backgrounds.